A youth football coach, Dele, is sent a link by another parent who made a season planner in Claude and wants to share it. The message went to the club mailbox Dele checks on weekends, but he logs in to Claude with a different address. What does he actually need to do?

The planner is a Claude artifact, and the link is an artifact invite. Since the change announced on December 10, 2026, the procedure is short:

1. Sign in to the Claude account he already has.
2. Open the invite while signed in to that account, and accept it.

The invited address and the account address no longer have to match. This works when the artifact's owner is on a Pro, Max, or Ultra plan, so the other parent's plan is the one that counts. Company domain restrictions remain in force.